On Sunday night, one of the data feeds behind a plumbing contractor's weekly report stops responding. The owner, Hakim, expects his numbers Monday morning and wonders whether the whole delivery will be held back.

Under the report-pack skill in Anthropic's Small Business plugin, it should still arrive. The skill tells Claude not to skip a run because a connector, the link to one of the owner's tools, has failed. The pack ships with the gap named. In practice, the `report-builder` skill marks the affected metric "n/a" and names the source that is down, and the briefing lists down sources in one quiet footer line. The skill explains that a pack with one gap and a note is useful, while a silent Monday reads as the plugin being broken and the owner stops expecting the report.